Marta, a backend engineer building a recipe assistant on Claude with Amazon Bedrock, has just switched her Python code to receive the answer piece by piece. The call comes back right away, and she is puzzled because she can't find a finished answer in what it returned.

That is how `converse_stream` is designed. It immediately returns an initial response containing a `stream` object, reached as `response["stream"]`. The object is a generator, meaning it hands out items one at a time as code iterates over it. Here the items are events, yielded while the model generates text, and each one carries a small chunk of the overall response. Marta gets at the content by looping over the generator:

```python
response = client.converse_stream(messages=messages, modelId=model_id)

for event in response["stream"]:
    print(event)
```